**Questions and answers: tool input in the Anthropic Go SDK's streaming tool runner (beta)**

*What does the streaming tool runner do for a Go program that calls the Claude API?*
Created by `client.Beta.Messages.NewToolRunnerStreaming`, it streams the responses, puts each message together, and runs the tool calls found in that message. The feature is in beta.

*Does it also confirm that a tool's input fits the tool's schema?*
No. Schema validation is not something the runner performs. When a runner's tool has `EagerInputStreaming` set, write the check into the handler, the function that carries out the tool call.

*Where is `EagerInputStreaming` set for a tool that the runner manages?*
On a `BetaToolParam` placed in `params.Tools`, where `params` is the `BetaMessageNewParams` given to the runner. This entry is an addition to the tool's place in the runner's `[]anthropic.BetaTool` slice, not a replacement for it.

*What else goes in that `BetaToolParam`?*
Alongside the field itself, fill it with the results of the tool's `Name()`, `Description()` and `InputSchema()` methods.

*How does the program show text while the runner works?*
Range over `runner.AllStreaming(ctx)` to get `events`, range over `events` to get each `event`, test the error in both loops, and call `fmt.Print(event.Delta.Text)`. Events other than text deltas leave that field empty, so printing them adds nothing to the output.

*How does the program get a message when the run is over?*
Call `runner.LastMessage()` after the iteration has finished. It returns the last message.